The Mapping Verification Checklist is part of `slide-templates.md`, the content mapping reference of the pitch-deck skill in Anthropic's anthropics/financial-services repository. It is run after data has been mapped to a pitch deck template and before moving to formatting, to verify that the mapping is complete. Its items fall into four categories: Data Completeness, Data Accuracy, Logical Consistency and Source Attribution.